**Troubleshooting: axt-verify rejects a checkpoint**

*Symptom.* `axt-verify`, Anthropic's verifier for the beta Access Transparency transparency log on Claude Platform, exits with status `1` over a checkpoint, the signed statement of the log's tree size and root hash.

*If the signature failed.* Each release trusts the published signing keys built into it, never a key chosen by the API, and a served checkpoint needs a valid signature from every built-in key. An outdated release is therefore a possible cause after a key rotation, when you are meant to upgrade on the switch date. The output lists the key hash of every signature on the checkpoint, plus the hash of the trusted key whose signature is missing or invalid. Each hash has 8 hex digits.

1. In Anthropic's published key fingerprints table, find the ECDSA key listed as signing on the date of the run. On a planned rotation's switch date, use whichever of the old or new key the checkpoint names.
2. If the checkpoint carries that key's hash while `axt-verify` names a different ECDSA key as trusted, install the release that carries the signing key.
3. Any other result, an unlisted hash included, is a security finding.

An extra hash can appear on checkpoints signed from February 5, 2027, which also carry the ML-DSA-65 key's hash. Unless your release has that key built in, this hash is not the reason for the failure.

*Other checkpoint causes of status `1`:*

- The origin line names a different log.
- The signed note is malformed, for example with a root hash that is not 32 bytes.
- The log shrank or cannot prove that it extends your saved checkpoint.
- Two signed checkpoints share a tree size but differ in root hash.
- A `--from` file's signature does not verify under the built-in ECDSA key.
- A `--from` or `--from-trusted` file has another origin.